Beginning a task on a laptop, steering it from a phone, and reviewing it in a browser is possible because Claude Cowork supports those actions on desktop, web, and mobile alike. Previews of files Claude creates, scheduled tasks, projects, connectors, and skills and plugins are found on all three surfaces too, as is resuming a session begun elsewhere. Local connectors and plugins with local MCP servers still depend on the Claude Desktop app.